**Two buckets, two infrastructure definitions**

For a period after a storage move, the old Amazon S3 bucket still contains your data, and Anthropic has to be able to reach it. That need shapes how you provision the replacement in Enterprise Frontier Safeguards (EFS, beta on Claude Platform). With Terraform, start a new folder for the new bucket. With CloudFormation, create a new stack. The shortcut to avoid is changing the stack you already have so that it targets the new bucket, since that update is what takes the old bucket out of Anthropic's reach.